**The tier-quality assumption belongs in the walk's plan**

The tier-quality assumption says that, at the same effort level, a more capable Claude model tier delivers higher quality. A staircase walk, which searches model × effort cells for the cheapest one above a quality floor, depends on it, so the plan should name it explicitly. It held in every measured pair, yet a particular workload could bend it. Where that happens the walk mis-prunes, dropping cells it should have kept. Catching such an error is part of the purpose of the registered confirm.